# How to run the Anthropic Terraform provider from a pipeline

Automation that uses the Anthropic Terraform provider against the Claude API should authenticate with Workload Identity Federation. The job presents an identity token from its identity provider, and a federation rule decides which service account it acts as. `ant auth login` profiles are meant for people running Terraform at a terminal.

1. **Set up federation.** You need three objects: a service account, an issuer and a rule. To create them with Terraform, first run `ant auth login --profile admin --scope org:admin`, then apply the configuration that defines them once from a terminal.
2. **Write the identity token to a file.** The job does this with the workload's token. Where the token comes from depends on your identity provider.
3. **Create a federation profile.** This JSON file names the rule, the service account, the organization and the token file. When the rule spans several workspaces or all of them, the file's `workspace_id` setting says which workspace to use. Store the file as `configs/<name>.json` in the configuration directory.
4. **Select the profile.** Set `ANTHROPIC_PROFILE` to the same `<name>`. A file saved as `configs/deploy.json` is selected like this:

```bash
export ANTHROPIC_PROFILE=deploy
terraform apply
```

On GitHub Actions, the profile cannot be swapped for the federation environment variables. A single `terraform apply` makes two connections, one for the plan and one for the apply. The API by default honors a GitHub Actions identity token just once, so the second connection relies on the access token that the profile saved. Without a profile, the apply fails.